# Troubleshooting: List Federation Rule Workspaces in the Claude API

This entry covers two problems with `GET /v1/organizations/federation_rules/{federation_rule_id}/workspaces`, the Claude API call that reports where a federation rule is enabled.

## The credential is not accepted

**Likely cause:** the bearer value is an Admin API key. The reference form of the request makes this mistake easy, since its variable name suggests a key:

```bash
curl https://api.anthropic.com/v1/organizations/federation_rules/$FEDERATION_RULE_ID/workspaces \
    -H 'anthropic-version: 2026-10-21' \
    -H "Authorization: Bearer $ANTHROPIC_API_KEY"
```

Admin API keys do not work here. What goes after `Bearer` must be an OAuth access token, and that token must have the `org:admin` scope.

**Fix:** replace the credential with a token from one of the two supported origins. Either run `ant auth login --scope org:admin`, or use a token that comes from a workload identity federation rule. If you already send an OAuth access token, confirm that its scope is `org:admin`.

## A workspace you expected is missing from the list

**Likely cause:** the rule reaches that workspace by a route other than an explicit enablement. The endpoint reports explicit per-workspace enablements and nothing else. A rule configured with `applies_to_all_workspaces`, or one that uses a legacy single `workspace_id`, expresses its coverage in those fields instead.

**Fix:** look at `applies_to_all_workspaces` and `workspace_id` on the federation rule itself before concluding that a workspace is not covered. A short or empty `data` array from this endpoint does not settle the question for such rules.